**Can a key be refused by the Compliance API for reaching too far?**

*I always assumed keys fail for having too little access. A colleague says ours failed for covering too much.*

Your colleague describes a real case in the Claude Compliance API. It applies to a linked Claude Console organization with Enterprise Frontier Safeguards. If a key was created there before the Compliance API turned on for that organization alone, the key can cover every organization under the parent, and the request is rejected. The response is a 400 with `error.type` of `invalid_request_error`, and `error.details.error_code` holds `api_key_not_restricted_to_organization`. Look for that code to confirm the diagnosis. A newly created Console Admin API key from the same organization is restricted to it, and that is the key to resend with.